The `cold-start-interview` skill in Anthropic's ai-governance-legal plugin (claude-for-legal repository) tells Claude to verify legal facts that the user states during setup. When an answer includes a rule citation, statute number, case name, deadline, threshold, jurisdiction or registration number that can be sanity-checked, the check happens before it is written into the configuration. Conflicts with Claude's understanding or with pasted material are raised for confirmation and tagged `[premise flagged — verify]`. The skill's reason is that a wrong fact in CLAUDE.md propagates into every future output.